Monitoring code for a warehouse restocking assistant alerts the manager whenever a job stops for having spent its allowance. One afternoon a job sits still with no alert. The supplier-search thread has hit the spending ceiling, while the ordering thread is waiting for someone to approve a tool call.

In a Claude Managed Agents (beta) multiagent session, a pending ask outranks the session budget's cap. With one thread waiting on `requires_action` and another paused at `budget_reached`, the session as a whole reports `requires_action`, which is why a check for `budget_reached` alone stayed quiet.

The approval still needs an answer, and the budget doesn't stand in its way. Answering is a settle event, meaning an event that settles work already in progress, such as `user.tool_confirmation`, `user.tool_result` or `user.custom_tool_result`. The developer sends the answer as usual. To resume the thread paused at the cap, the developer changes or removes the budget with a session update.